Writing a handover runbook for a ski-resort concierge bot, an engineer wants a checklist of what to collect, what to decide and what to leave alone before the storage stack is created.

The CloudFormation template for an Enterprise Frontier Safeguards (EFS) Amazon S3 bucket on Claude Platform already sorts its six parameters that way:

| Group | Parameters |
|---|---|
| Values you are given | `OrganizationId`, `UserProfileId`, `RoleDigest` |
| Your choices | `BucketName` |
| Values with a default | `TranscriptsExpiryDays` ("28"), `ReviewExpiryDays` ("2555") |

`TranscriptsExpiryDays` stays at its default unless Anthropic gives another number. `ReviewExpiryDays`, the lifetime of review files such as cases and responses, can be chosen. The file is deployed as it is, so the value goes on the command line instead of into the template:

```
--parameter-overrides OrganizationId=... BucketName=... RoleDigest=... ReviewExpiryDays=<days>
```

The runbook should point to the file that the Claude Console provides, not the review copy that Anthropic publishes.